A community radio network schedules playlists at all hours with an assistant that reaches its music catalog over an MCP tunnel on Claude Platform (research preview). Its engineer must replace the in-house certificate authority and has considered building a second tunnel just to avoid a gap.

One tunnel is enough. It can hold up to two active CA certificates at a time, and that allowance is what permits zero-downtime rotation: the incoming CA can be registered while the outgoing one is still active. The upload goes to the Tunnels REST API:

```
POST /v1/tunnels/{tunnel_id}/certificates
```

The call needs a Workload Identity Federation (WIF) access token with the `workspace:manage_tunnels` scope; Admin API keys are not accepted. Two is the ceiling, so the plan cannot keep three authorities active together. The proxy's server certificate must be signed directly by a registered CA.